A QA tester who joined a team last week keeps asking colleagues what is planned now, what comes next, and how a given ticket reached its present state. The answers live in Shortcut, and she would like Claude to look them up.

The marketplace listing of the Shortcut plugin for Claude shows twelve retrieval tools, the actions whose names begin with `get_`. Iterations are covered by `get_current_iterations`, `get_upcoming_iterations` and `get_iteration`. For stories there are `get_story` and `get_story_history`. Larger planning items have `get_epic`, `get_objective` and `get_project`. People are covered by `get_member` and `get_team`, and written material and files by `get_doc` and `get_file`. She asks her questions in natural language, and Claude sees only what her own Shortcut account can see.